**I lose half my morning flipping between apps to work out which contracts are stuck on me and which are stuck on somebody else. Does the Signeasy plugin for Claude actually separate those?**

According to its Claude marketplace listing, it does. The Signeasy plugin shows which contracts need your action, which are waiting on other people, and which have been completed. The listing also describes quick visibility at the level of individual signers: who has already signed and who is still pending. The stated purpose matches the problem you describe, since the listing says this lets users "stay on top of contract workflows without switching tools."